Searching the agent builder for a `token` or `password` setter, the developer of a firmware issue-labeling tool comes up empty. Her Java agent needs GitHub's tool server, and she assumed the login would sit beside the URL.

Claude Managed Agents, reached through `client.beta()` in the Anthropic Java SDK, divides an MCP connection between two objects. An MCP server is an outside server whose tools the agent uses. The agent declares only that server's name and URL, with no authentication. Credentials go in a vault, a separate object that stores them, and the session attaches the vault or vaults holding credentials for those MCP server URLs.

```java
// On AgentCreateParams.builder(): name and URL, no auth
.addMcpServer(BetaManagedAgentsUrlMcpServerParams.builder()
    .name("github")
    .url("https://api.githubcopilot.com/mcp/")
    .build())

// On SessionCreateParams.builder(): the vault with the credentials
.addVaultId(vault.id())
```

She stops looking for an auth field on the agent and stores the GitHub credential in a vault.